# Briefing: Questions About the Claude Code Monitoring Guide's Sample Report

**What is the file?** `sample-report-output.md`, in Anthropic's GitHub repository anthropics/claude-code-monitoring-guide, is an example "Claude Code Productivity Report" dated June 1, 2025 to June 7, 2025. Its footer reads: "This report was automatically generated using Claude Code metrics and Linear MCP integration."

**Can its numbers be cited as evidence?** They should not be read as real results. The figures and the Linear tickets are sample data, including the executive summary's "17% improvement in commit velocity."

**How does it present productivity change?** It contrasts "Before Claude" with "After Claude" on five measures. Average feature implementation time appears in days. Commits per week, review cycles, merge time and pull request size in lines of code each come with a percentage change. Merge time, for instance, moves from 7.5 hrs to 6.3 hrs, shown as -16.0%.

**What kind of advice does it end with?** It gives three recommendations, all resting on the sample data. "Conduct MultiEdit Training" addresses a tool with very high acceptance and relatively low usage. "Implement Cost Guardrails" proposes alerts when a session passes a token threshold, which the sample sets at 5,000 tokens. "Optimize Write Tool Prompts" responds to the Write tool's lower acceptance rate.

**How does a team get its own version?** The repository supplies a prompt template for that purpose in `report-generation-prompt.md`.